**Q: I spend half my day hopping between my terminal and my browser, and it's getting old. Is there any way to have Claude Code drive the browser for me?**

There is a feature for that, called Claude in Chrome. Claude Code 2.0.72 added it with a Beta label. It lets you control your browser directly from Claude Code, and it works together with the Chrome extension found at https://claude.ai/chrome.

So two pieces are involved: Claude Code, where the feature arrived in version 2.0.72, and the Chrome extension that it works with. A later release, 2.1.0, shortened the help text in the Claude in Chrome notification and made it stay visible until dismissed.